Whether you work in Claude.ai or in Claude Code, getting Claude to standardize laboratory instrument files starts with downloading a ZIP file. An individual Claude.ai user can upload it personally, an Organization Owner on Team or Enterprise can upload it for the organization, and a Claude Code user unzips it locally. That ZIP contains `instrument-data-to-allotrope`, the Instrument Data to Allotrope skill.